**The `VideoSession` React example for the Zoom UI Toolkit**

`VideoSession` is the `'use client'` React component that the Zoom plugin for Claude uses to show the Zoom Video SDK UI Toolkit. Its `useEffect` POSTs `sessionName`, `userName` and `role` to `/api/zoom-token` for a JWT signature, dynamically imports the toolkit's default export and CSS, and renders the session into a `div` held by `containerRef`.

```typescript
const response = await fetch('/api/zoom-token', {
  method: 'POST',
  body: JSON.stringify({ sessionName, userName, role: 1 })
});
const { signature } = await response.json();

const uitoolkitModule = await import('@zoom/videosdk-zoom-ui-toolkit');
const uitoolkit = uitoolkitModule.default;

// @ts-ignore
await import('@zoom/videosdk-ui-toolkit/dist/videosdk-zoom-ui-toolkit.css');
```